**`computer_20251124` and mismatched advisors on Claude Fable 5.2**

On Claude Fable 5.2, the `computer_20251124` tool returns a 400 everywhere except Amazon Bedrock. An advisor other than `claude-fable-5-2` or `claude-mythos-5-2` also produces a 400. Captured requests that use either one cannot be converted for replay. To measure that traffic against the preserved-thinking check, which verifies that replayed `thinking` blocks match their conversation, use the model it currently runs on, provided that model runs the check.